Suppose a long-running coding agent built on Claude Managed Agents works through so many steps that its conversation history has to be condensed to fit the context window. The developer never opted in, because compaction (beta) is always on in Managed Agents, yet the step is still visible. One event is emitted for each compaction of the session's history, and its name is `agent.thread_context_compacted`.